`github_app_link_allowlist_updated`, returned as a `GitHubAppLinkAllowlistUpdated` object, is a Claude Compliance API activity in the `GET /v1/compliance/activities` feed. It concerns the organization's allowlist of GitHub accounts for the Claude GitHub App, and it is recorded when that allowlist is turned on, turned off, or has its accounts changed. The required boolean `enabled` gives the state after the update: whether the allowlist is now on.

```
GET /v1/compliance/activities?activity_types[]=github_app_link_allowlist_updated
```